**How unrecognized tag values are reported in token usage**

When usage is grouped by a tag in the `claude_apps` namespace and a row's value is not among that key's values, Get Token Usage By Dimension substitutes a placeholder. A value with an ID shows as `anthropic:unknown:<id>`, where `<id>` is that ID, and a value without one shows as plain `anthropic:unknown`. Filtering on either label is supported. The placeholders appear in `group.tags` in responses from `GET /v1/organizations/analytics/usage`, a Claude API endpoint that is in beta and returns a 400 error for organizations with HIPAA readiness enabled.